# Before and after: an AWS key policy block in the EFS instruction file

A company on Claude Platform sends `customer-key-setup.md` to a customer who will create an AWS KMS key for Enterprise Frontier Safeguards (EFS), a beta feature. The template's AWS part contains this replacement for the `StringEquals` block of the key policy:

```json
"StringEquals": {
  "kms:EncryptionContext:anthropic:org_uuid": ["<ORGANIZATION_UUID>"],
  "kms:EncryptionContext:anthropic:user_profile_id": ["<USER_PROFILE_ID>"]
}
```

Both placeholders must be gone before the file leaves the company. For the first, an administrator opens the Claude Console's organization settings page (platform.claude.com/settings/organization) for the organization that carries customer traffic, not the internal one, and copies the UUID without its `org_` prefix. For the second, the administrator uses this customer's user profile ID. With a made-up UUID, the edited block reads:

```json
"StringEquals": {
  "kms:EncryptionContext:anthropic:org_uuid": ["3f2b8c1e-7a54-4d09-9c61-5e0a2b7d4f18"],
  "kms:EncryptionContext:anthropic:user_profile_id": ["uprof_011CZkZCu8hGbp5mYRQgUmz9"]
}
```

The same placeholders appear near the top of the file, where the two IDs are listed as what ties the key to the customer's account with the company. Every occurrence gets replaced. One more edit remains: adding where the customer should send the key details.

The customer then creates a new key in their own AWS account by following Anthropic's AWS KMS guide for customer-managed keys (CMEK), departing from it twice. They paste in the block above, and they do not limit the key to specific workspaces. They skip the "In Claude" parts and anything about the Claude Console, which stay with the company. What comes back is the key's ARN. The company registers the key with Anthropic, which uses it to encrypt certain data at rest.